**Taking over an observability API key in Terraform after an import**

*Our `anthropic_beta_telemetry_destination` is now imported. It authenticates to our observability platform with an API key in a request header. How do I manage that header from Terraform from here on?*

Set `headers_wo` and a new `headers_wo_version` on the resource, and include both in the same apply. That is how the Anthropic Terraform provider brings the headers under management.

You have to add `headers_wo` yourself. The API never returns the header values, so the configuration generated during the import doesn't contain that argument.

The import itself didn't remove anything. An imported telemetry destination keeps the request headers it sends to your observability platform, including the platform's API key.